**A developer asks:** SPIRE plus Claude API federation: which server settings control the `iss` and `iat` claims?

**Answer:** Only `iss` needs your attention. SPIRE Server copies its `jwt_issuer` setting into the `iss` claim of each JWT-SVID (the signed JWT that carries a workload's SPIFFE identity), and it sets `iat`, which Anthropic also requires, on its own. Make `jwt_issuer` identical to the `issuer_url` of your Anthropic federation issuer. In `discovery` mode, that is the public URL of the OIDC discovery endpoint:

```text server.conf
server {
    trust_domain = "prod.example.com"
    jwt_issuer   = "https://oidc-discovery.prod.example.com"
    # ...
}
```

With this configuration, you register `https://oidc-discovery.prod.example.com` as the `issuer_url`. The trust domain doesn't have to share that hostname.